**A quick check for prompt clarity**

*How can I tell if my Claude prompt is clear? It reads fine to me, but I wrote it.*

Hand it to a colleague who has minimal context on the task and ask them to follow it. If they would be confused, Claude will be too. Anthropic calls this the key test for clear prompts, and it holds for current Claude models, including Claude 4.6 and later models and Claude Haiku 4.5. Choose someone outside the task, since Claude is best treated as a brilliant new employee who lacks context on your norms and workflows. Where your colleague gets stuck, explain more precisely, for example by stating the output format and constraints.